People who supply Claude with context by copying and pasting are the intended attendees of a live session that Anthropic scheduled with its partner Andela. For that audience, the session was planned to demonstrate connectors, the links between Claude and everyday tools like email, calendar, files and chat, showing how they carry context into Claude and allow it to act. The webinar is called "Connectors: put Claude to work in the tools you use every day."